**Q: Last I checked, Home and End did nothing in most Claude Code lists, and the `/mcp` tool list ignored my paging shortcuts. Is that still how it works?**

Both of those describe older versions. Before v2.1.280, most lists other than list panels such as `/skills`, `/mcp` and `/tasks` ignored Home, End and any custom `select:first` or `select:last` bindings. From v2.1.280 on, those lists apply your `select:first` and `select:last` bindings, whose defaults are Home and End.

The `/mcp` tool list changed later. Before v2.1.283, it paged with fixed PageUp and PageDown keys regardless of what you had bound. List panels such as `/mcp` now apply your `select:pageUp` and `select:pageDown` bindings from `~/.claude/keybindings.json`.